A positive change in net working capital consumes cash (a working capital build), while a negative change supplies cash (a working capital release). In a discounted cash flow forecast that figure can be sized as a share of delta revenue, meaning the amount by which revenue changed, and it usually falls between -2% and +2% of that change. This is the working capital method Claude uses under the dcf-model skill, which Anthropic publishes in the model-builder plugin of its financial-services repository.